Claude Opus 4.8's context window was 1M tokens at the model's launch on May 28, 2026, and that size applied by default on four platforms: the Claude API, Amazon Bedrock, Google Cloud, and Microsoft Foundry. The maximum output was 128k tokens. Its model ID, the value for the `model` field, was `claude-opus-4-8`:

```json
{
  "model": "claude-opus-4-8"
}
```